Stdin and file descriptor 3 connect a Claude Code self-hosted runner to the child, the Claude Code process serving a session. Stdin is the runner's control channel, carrying token rotations and session-end signals. Descriptor 3 is a pipe from which the runner reads the child's activity signals to drive idle and startup timeouts, so a wrapper script must neither close nor reuse it. Stdout can be redirected. A plain handoff keeps both channels intact:

```bash
exec "$CLAUDE_RUNNER_CLAUDE_BIN" "$@"
```

Self-hosted environments are in public beta on Team and Enterprise plans.